**Checkpoint (Claude Code)**

A checkpoint is a restore point that Claude Code creates at each prompt you send that starts a turn. Claude Code snapshots the files Claude edits so that you can restore them later by rewinding. One limit applies to shell commands: rewinding doesn't undo a Bash command's changes to a file unless Claude had already used its file editing tools on that file in your conversation.